The succession process in SEP-2085, a Model Context Protocol governance proposal created on 2025-12-05, was designed to allow quick succession while maintaining checks through the existing maintainer structure. It was chosen in place of an open election. Remaining Lead Maintainers appoint the successor, by majority vote if there are several of them. When no Lead Maintainer is left, the Core Maintainers appoint one by majority vote within 30 days. SEP-2085 has Final status and is preserved as a record of the accepted design, so changes made afterward do not appear in it.